Requests to Claude can keep going through even after a five-hour session limit, a weekly limit, or the Fable weekly limit on Max and Ultra has been fully used. They move to pay-as-you-go pricing and continue until the subscriber's monthly spend limit is reached, or until the balance is empty and automatic top-ups (auto-reload) are turned off. This handoff happens on Pro, Max, and Ultra plans that have usage credits enabled.